Mei-Ling, a data engineer at a university with a Claude Enterprise organization, wants the complete set of grants for a large role. Her first attempt asked for "page 2" with a number, the way another service she uses works.

The Claude API's List RBAC Role Permissions endpoint (beta, and limited to Claude Enterprise organizations) paginates with a cursor instead. Each response holds `data`, an array of `BetaRBACRolePermission` objects; `has_more`, a boolean telling whether results exist beyond this page; and `next_page`, an opaque string or null. Mei-Ling copies the `next_page` value unchanged into the optional `page` query parameter of her next request:

```bash
curl "https://api.anthropic.com/v1/organizations/rbac_roles/$RBAC_ROLE_ID/permissions?page=eyJjdXJzb3IiOiAicmJhY19yb2xlXzAxIn0" \
    -H 'anthropic-version: 2026-10-21' \
    -H "Authorization: Bearer $ANTHROPIC_API_KEY"
```

She collects `data` from every response and repeats the request while `has_more` is `true`.